# Preparing Google Cloud and GitLab to run Claude Code on Agent Platform

Claude Code for GitLab CI/CD is in beta and is maintained by GitLab. It can send its model requests through Google Cloud's Agent Platform. These steps prepare such a job with Workload Identity Federation (WIF), which lets a GitLab job impersonate a Google service account using the job's own OIDC token.

**1. Prepare the Google Cloud project.** Three things must be in place before the job can run:

- Google Cloud's Agent Platform API is enabled in the project.
- Workload Identity Federation is configured to trust GitLab OIDC.
- A service account exists with Google Cloud's Agent Platform permissions.

**2. Add four CI/CD variables in GitLab**, under Settings → CI/CD → Variables:

| Variable | Value |
|---|---|
| `GCP_WORKLOAD_IDENTITY_PROVIDER` | Resource name of the WIF provider |
| `GCP_SERVICE_ACCOUNT` | Email of the service account |
| `GCP_PROJECT_ID` | ID of the Google Cloud project |
| `CLOUD_ML_REGION` | Agent Platform region, for example `us-east5` |

**3. Leave the prefix off the provider name.** The value starts at `projects/`, with no `//iam.googleapis.com/` in front:

```text
projects/123456789/locations/global/workloadIdentityPools/my-pool/providers/my-provider
```

The job supplies that prefix itself when it writes its credential configuration:

```json
"audience": "//iam.googleapis.com/${GCP_WORKLOAD_IDENTITY_PROVIDER}"
```

**4. Set the job variables.** In `.gitlab-ci.yml`, the example `claude-vertex` job sets three values: the switch for Agent Platform, the region, and the project, which it copies from `GCP_PROJECT_ID`.

```yaml
variables:
  CLOUD_ML_REGION: "us-east5"
  CLAUDE_CODE_USE_VERTEX: "1"
  ANTHROPIC_VERTEX_PROJECT_ID: "$GCP_PROJECT_ID"
```

`ANTHROPIC_API_KEY` plays no part in this setup. It is required for the Claude API and is not used with Agent Platform.